Amara plans conferences and is scripting Claude agents to check venues, hotels and catering in parallel. She is sketching a message queue so they can talk, and a polling loop to collect their results.

The Claude Cookbook recipe "Multi-agent teams under latency pressure and budgets" (Python) already includes this coordination, using client-side tools taken from the Async multi-agent orchestration cookbook. Messages pass through an in-memory hub. Every agent can call `send_message`, which takes `recipient_ids` and `content`, and `wait_for_message`, which blocks until another agent sends a message or a helper finishes. The lead agent can call `create_subagents` to spawn helpers, passing `base_instruction` and `per_helper_instructions`. When a helper finishes, its final answer is delivered to the lead automatically. The hub also keeps per-agent tool-call counts and the run's log. If this team shape is unfamiliar, the orchestration cookbook is the place to start.